# Acceptable and Unacceptable Pages in an Initiation Report: A Comparison

Task 5 of the initiating-coverage skill, part of the equity-research plugin in the anthropics/financial-services repository from Anthropic, sets standards for how the final Word report looks and reads. The table contrasts what Claude is told to produce with what it is told to avoid.

| Aspect | Wanted | To avoid |
|---|---|---|
| Page content | Text and visuals together on every page, at 60-80% page density | A full page with only one chart, or multiple pages of pure text |
| Chart placement | Inline, one every 200-300 words of text | Charts grouped at the end of sections |
| Typography | Calibri, Arial or a similar professional font | Visible markdown such as #, ## or ** |
| Sentence openings | Numbers first | Generic statements |
| Comparisons | "vs." | "versus" |
| Evidence | Specific examples, with everything quantified | Vague statements |

Some requirements are a matter of presence. Headers and footers with page numbers must be there, section breaks must divide the major sections, and tables go inline with the text just as charts do. The prose must keep a professional tone and contain no typos or grammatical errors.

Four of the charts spread through the report are compulsory under the skill's checklist. Two cover revenue: a stacked area chart of Revenue by Product and a stacked bar chart of Revenue by Geography. Two cover valuation: a heatmap of DCF (discounted cash flow) Sensitivity and the Valuation Football Field.

The skill's sample of a good page starts with a section header and then alternates 200-word paragraphs with an embedded chart, a table and another chart.